**`autoCompactWindow` in Claude Code**

`autoCompactWindow` sets how full the context window gets before Claude Code compacts the conversation automatically. The value is a number of tokens with a minimum of `100000`, and Claude Code caps it at the context window of your model. Any settings file can hold it: user, project, local or managed. It is unset by default, in which case Claude Code picks a window tuned for your model.

```json
{
  "autoCompactWindow": 500000
}
```